A startup has hired its first in-house lawyer, Aisha, who has one free afternoon to get an AI helper for contract work running. She wants the whole setup laid out in order before she begins.

The quick start for Anthropic's Legal Productivity Plugin (GitHub repository anthropics/knowledge-work-plugins) has three steps. First, she installs the plugin:

```
claude plugin marketplace add anthropics/knowledge-work-plugins
claude plugin install legal@knowledge-work-plugins
```

Second, she configures her playbook by creating a local settings file, `legal.local.md`. It defines the organization's standard positions, encoding the team's negotiation playbook, risk tolerances and standard terms.

Third, she connects her existing tools via MCP, the method by which the plugin links to outside services through servers. The plugin works best when connected this way, and its pre-configured servers include Slack, Box, Egnyte, Atlassian and Microsoft 365.